`CLAUDE_CODE_OAUTH_TOKEN` on Claude Code's self-hosted runner gained a second possible prefix in version 2.1.332 (November 25, 2026). The prefix can end in `oat02-` as well as `oat01-`. Proxy rules and log scrubbers that match `oat01-` need to be updated for the new form, and they should mask the whole value of the token.